**The Enterprise Admin API key behind Claude Tag API requests**

The credential that authenticates the Claude Tag API, a beta for Claude Enterprise organizations that configures Claude as a Slack teammate, is an Enterprise Admin API key. A primary owner creates it with the `read:claude_tag` scope, adding `write:claude_tag` when it must make changes. Ownership rests with the organization and not with that person, so the key goes on working after its creator leaves. Because it outlasts whoever created it, the key must never be shared or checked into source control.